**Q: I'm fairly new to managing Claude Managed Agents with Terraform. I'd like to see where an agent's fetch tool is allowed to get its links from. Is there a field for that when I list agents?**

There is. In the Anthropic Terraform provider, the `anthropic_beta_agents` data source returns agents under `items`, and the field to read is `items.tools.agent_toolset_20260401.configs.web_fetch.url_sources`. It describes which sources contribute URLs that the `web_fetch` tool may fetch. Three read-only attributes sit inside it: `client_tool_results` covers the results of custom tools, `server_tool_results` covers the results of the `web_search` and `web_fetch` tools, and `user_input` covers URLs in the text of user messages. The `url_sources` value is always in the object form, and it is null when not set, which allows every source.